`developer` and `admin` are the two organization roles that matter for organization webhooks, a Claude API beta that delivers organization events to URLs called endpoints. An account with `developer` can list or get endpoints. An account with `admin` can do that and can also create, update, or delete endpoints and replace a signing secret. These role checks apply to personal keys, service account keys, and `org:admin` tokens that aren't scoped to a non-default workspace.